A contract research scientist has brain, blood and tumor samples arriving in the same week. She asks whether a single cutoff for mitochondrial content can serve all three single-cell RNA-seq datasets.

Mitochondrial percentage (MT%) is the share of a cell's counts that come from mitochondrial genes. The single-cell-rna-qc skill in Anthropic's bio-research plugin uses a hard threshold of 8% by default, and its scverse QC guidelines suggest adjusting by tissue. Brain and neuron samples may need a higher MT% threshold of 10-15%, since neurons naturally carry more mitochondrial content. Blood can be handled more stringently, at 5-8%. Tumor samples often need more permissive thresholds because of biological variation, and the guidelines give no specific figure for them. She sets each dataset separately: higher for brain, within 5-8% for blood, and looser for the tumors.